The Zoom plugin for Claude has a versioning and compatibility reference for Zoom's macOS Meeting SDK, and among its compatibility practices is a release checklist. The reference recommends maintaining this checklist for two kinds of flows, those that are host-only and those that are webinar-specific. The plugin is partner-built and lives in Anthropic's knowledge-work-plugins repository on GitHub.